CLUE (Claude Looks Up Evidence), Anthropic's internal security platform for detection and response, leaves a transcript of each investigation it runs. Anthropic says every investigation can be audited for exactly what Claude examined and how it reached its conclusions. These transcripts help Anthropic's Detection Platform Engineering team assess CLUE's accuracy, which the team found harder to quantify than speed.